**Submitting hundreds of prompts in one Python call**

To hand Claude Opus 5.5 a whole collection of prompts at once from the Anthropic Python SDK, build one entry per item and submit the list as a Message Batch. An entry pairs an ID of your choosing with the usual message fields. The fields are wrapped in `MessageCreateParamsNonStreaming`, the pair is wrapped in `Request`, and the finished list goes to `client.messages.batches.create()`. Below, `prompts` maps ticket IDs to prompt text:

```python
import anthropic
from anthropic.types.message_create_params import (
    MessageCreateParamsNonStreaming,
)
from anthropic.types.messages.batch_create_params import Request

client = anthropic.Anthropic()

requests = [
    Request(
        custom_id=ticket_id,
        params=MessageCreateParamsNonStreaming(
            model="claude-opus-5-5",
            max_tokens=4096,
            messages=[{"role": "user", "content": prompt}],
        ),
    )
    for ticket_id, prompt in prompts.items()
]

batch = client.messages.batches.create(requests=requests)
```